**Serving Claude Code plugins from a shared filesystem**

When everyone on a team can read the same shared folder, that folder can hold the team's Claude Code plugin marketplace. Read access to the path is what each user must have. To register it, a user opens a Claude Code session and supplies the directory's path as the argument of the marketplace add command, for example `/plugin marketplace add /Volumes/shared/claude-plugins`.